`mcp_servers` is a read-only list in the Anthropic Terraform provider's `anthropic_beta_bedrock_agent` data source. It shows the MCP servers that a Managed Agents agent on Amazon Bedrock connects to. Each entry holds an `aws_agentcore_gateway` object with two Strings: `gateway_arn`, the ARN of the gateway, and `name`, the server's unique name, which mcp_toolset configurations reference.

```hcl
data "anthropic_beta_bedrock_agent" "example" {
  agent_id = "<agent ID>"
}

output "servers" {
  value = data.anthropic_beta_bedrock_agent.example.mcp_servers
}
```